**Comparison: the two token requests in Zoom User OAuth**

The Express.js example in the Zoom plugin's REST API authentication guide (Anthropic's knowledge-work-plugins repository) makes two kinds of POST to `https://zoom.us/oauth/token`. One exchanges an authorization code, the value Zoom returns after a user grants permission. The other refreshes an access token.

Both requests send the same headers. The client ID and client secret are joined with a colon and base64-encoded:

```javascript
const credentials = Buffer.from(
  `${ZOOM_CLIENT_ID}:${ZOOM_CLIENT_SECRET}`
).toString('base64');

// headers
{
  'Authorization': `Basic ${credentials}`,
  'Content-Type': 'application/x-www-form-urlencoded'
}
```

| | Code exchange | Refresh |
|---|---|---|
| Location | `/auth/zoom/callback` route | `getValidToken(userId)` helper |
| Body | `grant_type=authorization_code&code=${code}&redirect_uri=${REDIRECT_URI}` | `grant_type=refresh_token&refresh_token=${tokens.refreshToken}` |
| Trigger | Zoom redirects the user back with a code | `tokens.expiresAt < Date.now() + 60000` |

The refresh condition includes a one-minute buffer, so a token that is about to expire is treated like one that already has. After refreshing, the helper stores the new access token and the refresh token found in the response. If the stored token has more time left, the helper returns it without contacting Zoom.

In the callback route, a failed exchange logs `error.response?.data` and replies with HTTP 500 "Authentication failed". The guide's list of common OAuth errors helps in interpreting such failures. An `invalid_grant` error comes from an expired or used code, and the solution is to restart the OAuth flow. An `invalid_client` error comes from wrong credentials, and the solution is to check the client ID and secret.